Analysts at an investment firm upload acquisition reports to a tool built on the Claude API. When a report says nothing about regulators, the tool sometimes still returns a confident paragraph about regulatory risk. The developer has been deleting these paragraphs by hand.

The fix to try is explicit permission for Claude to admit uncertainty. Anthropic lists this as a basic way to minimize hallucinations (text that is factually incorrect or inconsistent with the context), and it can drastically reduce false information. The prompt can supply the exact sentence to use:

```text
As our M&A advisor, analyze this report on the potential acquisition of AcmeCo by ExampleCorp.

<report>
{{REPORT}}
</report>

Focus on financial projections, integration risks, and regulatory hurdles. If you're unsure about any aspect or if the report lacks necessary information, say "I don't have enough information to confidently assess this."
```

`{{REPORT}}` marks where the report text goes.